Copying addresses from the browser seemed the quickest way for a developer at a rail operator to build the list of code that Claude in Slack may change. Trimming the protocol left strings like `github.com/northrail/timetable`.

Repository entries in a Claude Tag Bundle, the setup attached to Slack channels or workspaces, aren't written that way. A repository on github.com is `owner/repo`, here `northrail/timetable`, and a whole organization is `owner/*`. The `owner` part is a GitHub organization. A leading `host/` appears only for a GitHub Enterprise host, and `host` is never `github.com`.

```json
{
  "repositories": ["northrail/timetable", "git.northrail.example/signals/*"]
}
```

Entries with a host, `host/owner/repo` and `host/owner/*`, go in the write access list, `repositories`, only. The Claude Tag API is in beta and limited to Claude Enterprise organizations.